# Memo to a New Teammate: Owning Our Claude API Migration

You are taking over the move from an earlier Claude generation to a current model, so here is how I would scope it.

The work has seven parts. We need to be specific about the behavior we want, add modifiers that ask for quality and detail, request particular features explicitly, update the thinking configuration, move away from prefilled responses on the last assistant turn, reduce anti-laziness prompting (wording that pushed older models to be more thorough or use tools more aggressively), and pass thinking blocks back unchanged in an append-only history.

Start with the thinking items, since two mistakes there can cause a 400 error. One is about a parameter: Claude 4.7 and later models return a 400 error whenever a request includes `budget_tokens`. The other is about history. On models with preserved thinking, altering earlier messages, the system prompt or the tools invalidates the thinking blocks that come later, and the request can get a 400 error as a result. When you see that status after the upgrade, check both causes.

Our conversation loop should follow one rule. Take the assistant turn that the Claude API returns, append it to the history exactly as received with its thinking blocks intact, then append the next message. Code that strips thinking blocks, reformats a stored turn or rewrites an earlier entry breaks the rule.

Remove prefill in the same pass, because it is unsupported starting with Claude 4.6 models and Claude Mythos Preview. The prompt wording changes can follow once requests succeed.